Threads are the units in which agents run during a multiagent session of Claude Managed Agents (beta), one per agent. All of them work on the same filesystem, yet each has its own conversation history and its own tools. Nothing the coordinator has read or discussed reaches a subagent automatically. The coordinator has two ways to pass along something a subagent must act on: state it in the delegated message, or write it to disk where the subagent can read it.